**`claude mcp add --transport http`**

`claude mcp add --transport http <name> <url>` registers a Streamable HTTP MCP server, such as one running on your own machine, with Claude Code, Anthropic's command-line coding tool. The name is the label Claude Code uses for the server, and the URL is where it listens. This registers a local server as `quickstart`:

```bash
claude mcp add --transport http quickstart http://localhost:3000/mcp
```

Claude Code confirms where the entry was saved:

```text
Added HTTP MCP server quickstart with URL: http://localhost:3000/mcp to local config
```